**My Zoom integration is a backend automation job with no user-facing app, so I assume I want User OAuth with PKCE. Is that what the Zoom plugin recommends?**

No, you have the two flows swapped. The `build-zoom-rest-api-app` skill, the Zoom REST API reference in the partner-built Zoom plugin of Anthropic's knowledge-work-plugins repository, matches Server-to-Server OAuth (abbreviated S2S) with backend automation. It matches User OAuth with PKCE with user-facing apps. A backend job like yours therefore falls under Server-to-Server OAuth.

The skill's `concepts/authentication-flows.md` file explains the setup. It covers the S2S, User, PKCE and Device Code flows, and the skill cross-references `zoom-oauth` for a full OAuth implementation.